**`allowed_fallback_models`**

`allowed_fallback_models` is a field on each model returned by the Claude API's beta List Models endpoint, `GET /v1/models`. It holds the model IDs that this model accepts as `fallbacks[i].model` on the Messages API. The value is an array of strings or `null`. An empty array signals that the `fallbacks` parameter is not supported when this model is the primary.

```json
{ "allowed_fallback_models": [] }
```